Preparing a Zoom Contact Center channel on Android, such as chat or video, takes four steps in the lifecycle guide of the Zoom plugin in Anthropic's knowledge-work-plugins repository. Adding listeners comes last, after the service has been initialized with this call:

```
service.init(item)
```

The `item` argument is a `ZoomCCItem`, built in the step just before the call. The `service` it is handed to comes from the very first step, in which the app obtains it from `ZoomCCInterface`.